**Letting an agent read history, branch and commit**

Suppose a Claude Agent SDK agent should summarize recent activity in a local repository, see which files changed, start a new branch or commit work. These abilities come as a set of 13 tools made specifically for Git, including `git_log`, `git_status` and `git_branch`. The agent receives the whole set when it is connected to the Git MCP server, which exposes Git operations through MCP (Model Context Protocol), the open-source standard for AI-tool integrations.